`initial_events` on a Claude Managed Agents scheduled deployment (beta) lists the events that kick off each cron-triggered run. It must contain at least one starting event, and two types qualify: `user.message` or `user.define_outcome`. Either one meets the requirement. A minimal value in Python looks like this:

```python
initial_events=[
    {
        "type": "user.message",
        "content": [{"type": "text", "text": "Run the weekly compliance scan."}],
    },
],
```